Results from a bulk job came back to a landscaping design app with a gap: every planting plan for one garden center failed, while plans for the app's own demo account succeeded. The failed ones had been flagged so that the garden center would pay.

That flag is the cause. It belongs to Linked billing, the beta feature of Claude Platform OAuth that charges Claude API usage to a customer's own Claude organization, and Message Batches can't bill a customer. A request in a message batch that's marked for the customer is refused: its result is `errored`, with an `invalid_request_error`. Nobody is billed for it. The developer can resubmit those plans with `bill_to` set to `self` or without `billing_policy`, at the app's expense. An organization that Anthropic limits to billing customers can't use batches.